**Rotate token**, in the **Connection** section of an MCP tunnel's detail page in the Claude Console, invalidates the current tunnel token and issues a new one. The tunnel stays in service: cloudflared connections that are already established are not severed, so you can redeploy with the new value and let the old connections drain. **Archive** is the wrong tool for this job, since it stops the tunnel from accepting connections immediately and permanently. MCP tunnels on Claude Platform, which route traffic to private MCP servers, are in research preview and require requesting access.